**Review comments on a draft Claude Desktop rollout plan**

> *"Sign in on the admin workstation, then open the configuration window."*

Remove the sign-in. To build a configuration for mobile device management (MDM) deployment, launch Claude Desktop and remain on the login screen, without signing in or creating an Anthropic account. Use **Help → Troubleshooting → Enable Developer Mode**, then **Developer → Configure Third-Party Inference…**, from the macOS menu bar or, on Windows and Linux, the ☰ menu at top-left.

> *"Copy the app's saved configuration files to the second tester's laptop."*

Don't. Those files shouldn't move to another device or user account. Click **Export** in the configuration window.

> *"Use a separate workstation for the pilot and restricted configurations."*

Unnecessary. The window holds multiple named configurations; create, duplicate, and switch them with the top-right picker. **Apply Changes** and **Export** affect whichever is selected. Scope each exported profile to its group in the MDM.

> *"Give pilot Macs a base profile plus a small override profile."*

Change this to a single machine profile (installed for the whole computer) per Mac, with every key inside. Vary settings by scoping machine profiles to device groups, or serve per-user configuration from a bootstrap server.

> *"Get the ADMX template for claude.ai devices from the configuration window's Export menu."*

That menu's ADMX template and Profile Manifest cover third-party settings only. **Developer → Export Configuration Template…** can include Standard Claude Desktop settings.

> *"Swap the ADMX import in Intune with no impact."*

There is impact. You note values and assignments, delete the dependent profiles, delete the old import, import the new files, and recreate the profiles. A device's Claude settings go unenforced by Intune until its new profiles arrive.